**Rewriting the system prompt on turn twenty**

A writing assistant on the Claude API needs a stricter tone many turns into a cached chat. Rewriting the top-level system prompt would invalidate the system and messages caches, and touching the tool definitions would invalidate everything. On a model that supports it, the change can go at the end of the conversation instead, as a mid-conversation system message with `{"role": "system"}`, while the opening stays untouched. Direct editing remains the fallback where this feature is missing, as on Claude Sonnet 5, and moving to a supporting model isn't an option.